**As the admin for our Cowork plugins, can I roll one out so that people can't switch it off?**

Publish it as "Required." A Claude Cowork plugin distributed through your organization's private marketplace (the admin-managed catalog of company-approved plugins) with this option is installed and stays on, so users can't turn it off. It is useful for things like compliance checks that everyone needs to run the same way.

Take care not to confuse it with "Installed by default." That option also installs the plugin for everyone, but people can turn it off. "Required" is the only one of the three publishing options that keeps the plugin on, while the third, "Available to install," leaves installation up to each person.